**Our logs hold a few hundred Claude Messages API calls that failed with `cmek_key_disabled` this morning. The key is back on. Will they go through by themselves now?**

They won't. `cmek_key_disabled` comes with a 400 status, and it's what Messages API requests return in a workspace whose customer-managed encryption key (CMEK) is disabled. Re-enabling the key brings back access to the data the key protects, but requests that failed while it was disabled aren't retried. Any of those calls that you still need have to be sent again by your application. A different code, `cmek_key_unreachable` with a 503 status, covers the case where Anthropic can't reach the key, such as an outage of your key management service.